`claude mcp serve` gives another program access to Claude Code's tools.

```
claude mcp serve
```

For an organization that manages Claude Code in the terminal from the Enterprise Admin Console, the command is a bypass: calls coming from that other program skip the organization's permission rules. The sandbox that results from the console's **Allowed egress hosts** field continues to apply to them. Only controls outside Claude Code limit a developer's use of this route.